**Code review: token totals from a streamed Claude Messages API call**

The submitted Python code reads stream events parsed into dictionaries:

```python
output_total = 0
for event in events:
    if event["type"] == "message_delta":
        output_total += event["usage"]["output_tokens"]
        input_total = event["usage"]["input_tokens"]
```

**Comment 1: the `+=` is wrong.** The `usage` object on a `message_delta` event has the type `MessageDeltaUsage`, and its token counts are cumulative. Each value is already a running total, so adding values together counts tokens again. Assign the latest value instead.

**Comment 2: the input figure is incomplete.** A request's total input tokens are the sum of three fields: `input_tokens`, `cache_creation_input_tokens` and `cache_read_input_tokens`.

**Comment 3: nulls are unhandled.** All three input fields can be null in this object, whereas `output_tokens` is a number. The object's two other fields, `output_tokens_details` and `server_tool_use`, are nullable as well.

**Comment 4: the event's `delta` is ignored.** It carries `container`, `stop_details`, `stop_reason` and `stop_sequence`, each of which may be null. Recording `stop_reason` shows why the response ended.

Suggested revision:

```python
INPUT_FIELDS = ("input_tokens", "cache_creation_input_tokens",
                "cache_read_input_tokens")
inputs, output_total, stop_reason = {}, 0, None
for event in events:
    if event["type"] == "message_delta":
        usage = event["usage"]
        output_total = usage["output_tokens"]
        for name in INPUT_FIELDS:
            if usage.get(name) is not None:
                inputs[name] = usage[name]
        stop_reason = event["delta"].get("stop_reason") or stop_reason
input_total = sum(inputs.values())
```

The revision keeps the most recent non-null value of each input field. A field that stays null in every `message_delta` event adds nothing to `input_total`.